**Q: The key, scopes and headers are all verified, yet Claude Tag API responses arrive without any `anthropic-ratelimit-requests-*` headers. I suspect our proxy strips them. Could it be something else?**

Yes: the API may never have sent them. Those headers are added only after a request is checked against its rate-limit budget, and some organization-level conditions refuse the request before that point:

* The organization doesn't have the Claude Tag API. Every request then returns `404`.
* The organization isn't enabled for changes, or it has a restricted compliance configuration. The request then gets an access error.

Read the status and error first. A `404` on every call or an access error would explain the missing headers with no proxy involved. The API is in beta and is available to Claude Enterprise organizations only.